# Troubleshooting: An MCP Extension Does Not Take Effect on Protocol Version 2025-11-25

**Symptom.** Your Model Context Protocol (MCP) client or server supports an extension, an optional addition to the core protocol, such as `io.modelcontextprotocol/ui`. On a connection that negotiated `2025-11-25` or an earlier version, the `initialize` message from the peer has no `extensions` field in its capabilities, or the field lacks the identifier you expected.

**Why this can happen.** The published schemas for `2025-11-25` and earlier do not include `extensions`, and an implementation can conform to those versions without supporting it. SDKs that are able to carry `capabilities.extensions` through `initialize` are encouraged to do so, which lets extensions work consistently across protocol versions, but this is an encouragement and not a requirement. A missing field is therefore not a conformance failure on these versions.

**What to check.**

1. Verify that the SDK in use can both send and receive `capabilities.extensions`.
2. Verify that the extension itself supports the protocol version that the two sides negotiated.

**How to handle the missing declaration.** Do not assume support. An omitted `extensions` field and an omitted identifier mean the same thing: that extension is to be treated as unsupported by the peer.

The side that does support the extension then follows graceful degradation, the MCP rule for one-sided support, which leaves two options:

* Fall back to core protocol behavior and serve the request without the extension.
* Reject the request with an appropriate error, if the extension is mandatory.